Superpass, a Claude marketplace plugin about finding and reading the chip in a passport or ID card, includes two components. The first shares the plugin's name, Superpass, and connects to `mcp.superpass.me`. The second is called `superpass-passport`. Both appear under the heading "What's included" on the plugin's listing page on claude.com.